# Decision guide: can this application use thinking titles?

Thinking titles are a beta feature that streams short lines stating what Claude is working on during its reasoning. Four questions settle whether an application can use them.

**Which product does it call?** Only the Messages API supports titles. An application built on Claude Managed Agents cannot turn them on, since agents lack the `thinking` field and its display setting. Session events are the way to follow an agent's progress there.

**Which platform serves the requests?** Titles are in beta on the Messages API, for all models that support the feature, on Microsoft Foundry, Claude Platform on AWS, Amazon Bedrock, the Claude API, and both the Google managed and Anthropic managed versions of Claude Models on Google Cloud.

**Does it use the `bedrock-runtime` endpoint on Amazon Bedrock?** If so, the model matters. Fourteen models have beta support with no warning about the header: Claude Haiku 5.5; Claude Sonnet 5, 5.5 and 5.6; Claude Opus 4.7, 4.8, 5, 5.5 and 5.6; Claude Mythos 5.1 and 5.2; and Claude Fable 5, 5.1 and 5.2. Claude Haiku 4.5, Claude Sonnet 4.6, Claude Opus 4.5 and Claude Opus 4.6 are also listed as beta, but as Claude 4.6 and earlier models they might answer the `thinking-display-titles-2026-12-01` header with a 400 error.

**Which data handling rules already apply to the organization?** Zero data retention (ZDR) is compatible: `/v1/messages` with `display: "titles"` is ZDR eligible, subject to the restrictions on Covered Models. HIPAA-enabled organizations cannot use titles, because their requests return a 400 error when they send the titles beta header.